In the portfolio-rebalance-review skill of Anthropic's Claude for Financial Advisors plugin, the check that routes a review to one book-of-record system keeps running for the whole review rather than once up front. If the advisor mentions another source midway, Claude asks before pulling from it. Should a second system's figures get pulled anyway and disagree with the routed system on a material fact, such as a balance or a drift percentage, the skill treats the conflict as a blocking question for the advisor and not as a note in the output.